**Q: My shell exports `ANTHROPIC_API_KEY`, but my Anthropic Terraform provider block sets `profile`. The block wins, correct?**

Correct. With the default `platform`, a provider block uses the first credential that is set, and settings in the block come first. The full order is:

1. `api_key`, `auth_token`, or `profile` in the block
2. `ANTHROPIC_API_KEY`
3. `ANTHROPIC_AUTH_TOKEN`
4. The `ant` CLI profile named by `ANTHROPIC_PROFILE`
5. The workload identity federation variables
6. The `ant` CLI's active profile

If you removed `profile` from the block and set nothing else there, the exported `ANTHROPIC_API_KEY` would be used, ahead of `ANTHROPIC_PROFILE` and the active profile.